An analyst covering a conglomerate adds up its divisions' revenues and gets more than the company reported overall. She has to decide which total to divide by when showing each division's share.

Data Integrity Rule 8 of the S&P Global tear-sheet skill, in Anthropic's anthropics/financial-services repository, tells Claude to use consolidated revenue. For a "% of Total" column in a segment table, each segment's revenue is divided by consolidated total revenue as reported on the income statement, not by the sum of segment revenues.

The skill explains why: the sum of segments often exceeds consolidated revenue due to intersegment eliminations. Using the consolidated figure as the denominator keeps the percentages aligned with the total revenue shown elsewhere in the document. The segment mix calculation in Step 3b follows the same rule.